An answer from the fallback model with no `fallback` block in the response can look puzzling when you use server-side fallback, the Claude API beta for retrying refusals on another model. The block is missing because nothing was refused on that turn: the request went directly to the fallback model. Code that tracks these turns should look for a `fallback_message` entry. The mechanism behind the direct handoff is sticky routing.